A commercial real estate firm keeps thousands of leases, and its developer has built an assistant that answers questions about them with Claude. For each question, the search layer pulls many passages into the prompt, which fills a lot of context, and the developer wants a leaner way to decide which leases matter.

The technique that fits is called summary indexed documents. It is an advanced form of retrieval-augmented generation (RAG), the usual way of searching a collection with an LLM, and it is meant for exploring large document collections. Compared with traditional RAG methods, it ranks documents more efficiently and consumes less context. The developer has Claude write one concise summary per lease, and then has Claude rank those summaries by relevance to each question. The summarization recipe in the Claude Cookbook (https://platform.claude.com/cookbook/capabilities-summarization-guide) includes a code-based example.